A developer at a recipe site asks a Claude 3-era model for ingredient lists as JSON. The replies often open with a friendly sentence before the data, so he wrote a fragile routine that trims everything ahead of the first brace.

Prefilling addresses this directly. To prefill is to supply the beginning of Claude's response yourself. The evaluation output in the Claude Cookbook's retrieval augmented generation guide, published July 2, 2024 and written for Claude 3-era models, describes prefilling the response with a single character:

```
{
```

With that opening brace in place, Claude skips the preamble and outputs JSON directly. The response is more concise and easier for programs to parse, so the developer's trimming routine has no introduction left to remove. This description dates from the Claude 3 period and makes no claim about later models.